**Can I register a webhook so my backend hears about dynamic workflow runs in Claude Managed Agents?**

No, these events have no webhooks. In Claude Managed Agents (beta), a dynamic workflow run is a job the agent starts for work with many pieces, and you follow it through events on the primary thread's stream. Listing the session's events returns them too. There are seven types:

- `workflow_run.created`
- `workflow_run.status_running`
- `workflow_run.status_idle`
- `workflow_run.status_ended`
- `workflow_run.error`
- `workflow_run.phase_started`
- `workflow_run.phase_ended`

All seven include a `workflow_run_id` field, so use it to group events by run. Allow for one exception: on `workflow_run.error` the field is `null` when no run was created. You won't see the workflow itself or the agent's calls that start and manage runs.